A developer at a robotics lab plans to process raw camera frames from remote calls and wants log files while he debugs. He needs to know which startup settings to fill in.

The Windows quick start in the Zoom plugin's `video-sdk/windows` skill configures the Zoom Video SDK through a `ZoomVideoSDKInitParams` structure:

```cpp
ZoomVideoSDKInitParams init_params;
init_params.domain = L"https://zoom.us";
init_params.enableLog = true;
init_params.logFilePrefix = L"zoom_win_video";
init_params.videoRawDataMemoryMode = ZoomVideoSDKRawDataMemoryModeHeap;
init_params.shareRawDataMemoryMode = ZoomVideoSDKRawDataMemoryModeHeap;
init_params.audioRawDataMemoryMode = ZoomVideoSDKRawDataMemoryModeHeap;

ZoomVideoSDKErrors err = video_sdk_obj->initialize(init_params);
```

The domain is `https://zoom.us`, logging is switched on, and a prefix names the log files. All three raw data memory modes, for video, share and audio, are set to `ZoomVideoSDKRawDataMemoryModeHeap`. Here `video_sdk_obj` is the object from `CreateZoomVideoSDKObj()`, and `initialize` returns a `ZoomVideoSDKErrors` value.